A vault credential of type `environment_variable` gives a Claude Managed Agents session a secret for a service that is not an MCP server, such as a CLI, an SDK or a direct API call. The real value is substituted at egress, as the request leaves, so the sandbox sees only a placeholder. One exception remains: if a service sends the secret back, the sandbox can see it. The vault holding the credential is attached to the session through `vault_ids`.